**Playbook: lowering token spend across a mixed Claude workload**

An online shop calls the Claude Messages API for three jobs: one-line product titles, long support chats that use prompt caching, and an agent that refactors code. Effort, the parameter that sets how many tokens Claude spends on a response, is the main control in the steps below.

**Step 1: write the level down.** Find every request that omits `output_config.effort` and give it a value. Defaults vary between Claude models, and a sensible starting level depends on which model is called and what the workload is.

**Step 2: sort jobs by difficulty.** Product titles are simple and need to come back fast, which makes them candidates for `low`; that level can cut response time and cost significantly. The refactoring agent should not be lowered along with them, since agentic coding and complex reasoning benefit from higher levels.

**Step 3: measure before shipping.** How much a level changes results varies by task type. Run each job's real cases at the proposed level and review the output before deployment.

**Step 4: leave running chats alone.** Dropping top-level effort partway through a cached support chat can backfire. The top-level value helps shape the rendered prompt, so altering it between requests can invalidate prefixes cached on earlier turns. Where the model lacks per-message effort, pick the level when the chat opens and keep it fixed.

**Step 5: consider a task budget for the agent.** Task budgets hand Claude a token budget that spans the whole agentic loop, helping it regulate itself on long tasks. The budget is advisory.